**Briefing: how the Miller sample prepares an advisor for client questions**

*Subject.* Anthropic's Claude for Financial Advisors plugin includes `miller-demo.md`, a reference file of its onboarding skill. It is a fictional example of what the `/pre-meeting` skill produces, built around an invented couple, Jordan (61) and Casey (58) Miller. Its last three parts are the Proposed Agenda, the Talking Points & Anticipated Questions, and the Action Items Draft. This briefing covers the middle one.

*Bad news comes first.* In the sample, the portfolio trailed its blended 60/35/5 benchmark by 0.3 points for the quarter, driven by an underweight in international equity. The talking points tell the advisor to say so "first, and plainly".

*The plan is cited with its date.* The advisor quotes the financial plan as the planning platform last ran it, in May: an 81% probability of success, with retirement starting in 2030.

*Likely questions carry the prefix "Expect:".* Each is paired with a prepared reply:

- "Why are we behind the benchmark?" The reply points to the equity sleeve, the stock portion of the portfolio, which holds about 80/20 domestic to international against the model's 70/30.
- "Should we take Social Security at 62?" The sample recommends no claiming age. It says that claiming age is worth modelling in the planning software, including how long either spouse expects to keep working. The client snapshot earlier in the file notes that Jordan turns 62 in March.

*Division of roles.* The plugin's README states that Claude gathers, organizes, summarizes, compares and presents information, while the advisor exercises judgment, makes the recommendation and gives the advice.